**Q: My `values.yaml` for a Claude Enterprise MCP tunnel lists only two routes. Doesn't that already restrict the proxy's allowed addresses to those two hosts?**

The allowed addresses are a separate setting. Until you change it, the proxy uses the default private ranges. To narrow them, put an `upstream` key at the same level as `routes` and give it an `allowed_ips` list:

```yaml
gateway:
  config:
    routes:
      search: http://10.0.12.7:9000
    upstream:
      allowed_ips:
        - <IPv4 range that covers 10.0.12.7>
```

Your list replaces the defaults, so it has to cover every server that you route to. Choose the narrowest IPv4 ranges that do so, which protects against server-side request forgery.